An IT administrator named Fatima must record one approved Claude version for her company's container builds. Developers will start coding sessions, support staff will ask Claude for help in Slack channels, and she needs to know how old a release can be.

Her runners belong to a Claude Code self-hosted environment, which runs cloud sessions inside the company network and is in public beta on Team and Enterprise plans. The minimum Claude Code version depends on the setup:

- v2.1.224 or later for any runner.
- v2.1.229 or later to serve Claude Tag sessions.
- v2.1.352 or later when building for a self-hosted Agent Proxy.

The Slack sessions are Claude Tag sessions, so her floor is v2.1.229. If the company adopts a self-hosted Agent Proxy, she builds with v2.1.352 or later and adds the `iputils-ping` package for the egress check script.